"Map Current State" is the first step of the analysis framework in the process-optimization skill of Anthropic's Operations plugin. It gives Claude three instructions. Claude is to document every step, decision point and handoff in the business process. It is to identify who does what and how long each step takes. It is also to note manual steps, approvals and waiting times.